**How do I spot a cut-off block when streaming?**

*I parse Claude API stream events myself with Resumable Messages on. I keep waiting for `incomplete_content` to get filled, and it never does.*

A stream doesn't fill that field. In the Resumable Messages beta, the streaming signal is the `incomplete` field on the `content_block_stop` event:

```sse
event: content_block_stop
data: {"type": "content_block_stop", "index": 1, "incomplete": true}
```

A value of `true` marks the block as unfinished, and you must exclude it from the `content` you assemble. The SDK's streaming helpers handle this for you: they take the incomplete block out of `content` and place it in `incomplete_content`. A hand-written parser has to make the exclusion itself.